**I'm reading `paused_reason` on an `anthropic_beta_deployment` in the Anthropic Terraform provider. I assume something like `vault_not_found_error` has a nested message field I can output. Is that right?**

Not according to the resource's reference page, which lists no nested fields for `vault_not_found_error`. It is one of the error variants under the read-only `paused_reason.error.error` attribute, which holds the failed run's error for a deployment (a configured instance of an agent). Five other variants in that group are `session_resource_not_found_error`, `skill_not_found_error`, `unknown_error`, `vault_archived_error` and `workspace_archived_error`, and none of them has documented nested fields either. Those six names are part of a longer list of variants. Since `paused_reason.error.error` is read-only, you don't set any of them in your configuration.